**Q: If I set `QUICKDESIGN_SUPABASE_URL`, that redirects everything the QuickDesign CLI does, image and video generation included, doesn't it?**

No, its reach is much narrower. In `@quickdesign/cli`, `QUICKDESIGN_SUPABASE_URL` overrides the Supabase REST base, and only the `design` subcommands use it. Those are the commands that list, fetch, download or archive your saved creatives, such as `quickdesign design list`. When the variable is unset, the Supabase REST base defaults to the production project.

The CLI's API base URL has a separate variable, `QUICKDESIGN_BASE_URL`, whose default is `https://app.quickdesign.io`.